**Brand-new conversation, no response ID yet. Should I make up a placeholder string for Claude's cache diagnostics?**

Skip the placeholder and send `null`. A `diagnostics` object containing `"previous_message_id": null` opts the request into cache diagnostics on the Claude API when no prior message exists to compare against. With the Anthropic Python SDK, `null` is written as `None`:

```python
client = anthropic.Anthropic()

r1 = client.beta.messages.create(
    model="claude-opus-5-6",
    max_tokens=1024,
    cache_control={"type": "ephemeral"},
    system="You are an AI assistant analyzing a large document. <document>...</document>",
    messages=[{"role": "user", "content": "Summarize section 1."}],
    diagnostics={"previous_message_id": None},
)
```

Because the object is present, the API stores a fingerprint of this request under `r1.id`. Your second turn passes that `id`, which lets the API report where the prompt prefix diverged.